**The two `prefix_mismatch_behavior` values in one test plan**

`thinking.block_binding.prefix_mismatch_behavior` (Claude API beta header `thinking-binding-controls-2026-08-01`) takes a different value at each stage of a test for prefix check failures, which occur when content before a thinking block changes. Use `"drop_block"` for the stage where you change something deliberately: the response's `input_transformations` array then lists every invalid block, where an error would stop at the first. Use `"error"` for the real sessions, so any change your code makes returns the 400 error and fails the build. Run both stages against a model with preserved thinking, such as `claude-opus-5-6`.